# Troubleshooting: Claude Tag spend looks missing

These entries cover cases where Claude Tag, which is Claude working in Slack, has clearly been active but the spend figures in claude.ai show little or nothing. Two pages are involved: the usage page at `claude.ai/admin-settings/usage/claude-tag` and the analytics page at `claude.ai/analytics/claude-tag`.

**A busy channel shows $0.00 on the usage page.**
Check whether a promotional credit is covering the usage. The usage page breaks spend down by channel, but it doesn't count usage that a promotional credit pays for, and that usage displays as $0.00. Switch to the analytics page, find the **Spend by channel** table and read the **List price** column. It gives each channel's list-price spend for the current month, with credit-covered usage included.

**Work done this morning isn't on the analytics page.**
The analytics page refreshes once a day. Activity from today appears tomorrow.

**The analytics page is empty at the start of the month.**
This follows from the same daily refresh. A new month has no data until its first complete day has passed, so check again after that.

**Heavy one-to-one DM use doesn't appear in the split by kind of work.**
The analytics page divides channel spend into Engaged, Proactive, Scheduled and Monitoring. One-to-one DMs from members who have connected a Claude account are left out of that split. Those conversations bill to the sender's own seat rather than to the organization's usage balance, and the seat's usual limits cap them. Their absence from the categories is expected behavior.